Enabling async tools on a scheduled deployment in Claude Managed Agents (beta header `managed-agents-2026-04-01`) asks for them on every session that the cron schedule creates. When a particular run can't have them, that run fails while the deployment remains unpaused, unlike failures such as an archived environment. For repeated failures, the remedy is a deployment update that sets `async_tools: {type: "disabled"}`. The failed deployment runs show the error type `session_creation_rejected_error`.